**Q: Can I pass a wildcard like `"report-*"` to enable a group of skills in the Python Agent SDK?**

No. `ClaudeAgentOptions.skills` limits the main agent's skills and accepts either `"all"`, which enables every discovered skill, or a list of exact skill names. From Python Agent SDK 0.2.129, malformed and wildcard-form names are rejected with a `ValueError` before the Claude Code process starts.

If you also pass `tools`, include `"Skill"` in that list. The skill names below are examples:

```python
from claude_agent_sdk import ClaudeAgentOptions

options = ClaudeAgentOptions(
    skills=["report-weekly", "report-monthly"],
    tools=["Bash", "Skill"],
)
```

With `skills` set and `setting_sources` unset, only user and project settings load.